A user who needs a higher spend limit can ask the admin for one directly, with no need to leave Claude. Warning comes first at the 75% threshold and then at 95%, delivered inside the app. Anthropic announced both the increase request and these in-app spend notifications on July 2, 2026 as features for users of Claude Enterprise.